**We run `claude-sonnet-4-6` in production. Is adding the newest MCP header enough to get screenshots from tools?**

No. Claude Sonnet 4.6 falls under "Claude 4.7 or earlier", where these images are never delivered. The MCP connector (beta), which connects the Claude Messages API to remote Model Context Protocol (MCP) servers, always leaves tool images out in four cases:

- The request lacks the `mcp-client-2026-11-21` beta header.
- The tool reports an error.
- The model is Claude Mythos Preview, or a Claude 4.7 or earlier model.
- The deployment is a Microsoft Foundry one hosted on Azure.

Any one of these is enough, and a `text` block stands in for the image. Move to a model outside that group, such as `claude-opus-5-6`, and check the other three cases.